**Q: `inference_geo` unset on my agent. Which region gets used?**

Requests fall through to the workspace's `default_inference_geo`. The `anthropic_beta_agent` data source in the Anthropic Terraform provider reads a Claude Managed Agents agent, and its `model.inference_geo` field is a read-only String giving the geographic region for model inference. A value there tells you the region configured on the agent's model. If it is unset, the workspace-level default decides, so that workspace setting is the place to check next.

```hcl
output "inference_geo" {
  value = data.anthropic_beta_agent.example.model.inference_geo
}
```